**Q: A teammate mentioned that Claude Code can "ask a second model for advice" in the middle of a task. What is that, and do I have to trigger it myself?**

That is the advisor tool. It pairs your main model, the one doing the work, with a second and typically stronger model that Claude consults at key moments. Typical moments are before committing to an approach, when stuck on an error that keeps recurring, and before declaring a task complete.

The responsibilities are split: you choose which model acts as the advisor, and Claude decides when to call it, so you don't trigger each consultation. Be aware that the advisor in Claude Code is deprecated and turns off in January 2027.